**First time wiring internal docs into Claude. Do I just dump the text in as one blob?**

Give it structure, and add an instruction to use it. A pattern from Anthropic's IT support example puts the entries in a `<kb>` block, where every `<entry>` carries an `<id>`, a `<title>` and its `<content>`:

```text
<kb>
  <entry>
    <id>1</id>
    <title>Book a meeting room</title>
    <content>1. Open the room calendar
2. Pick a free slot
3. Confirm the booking</content>
  </entry>
</kb>

When helping users, always check the knowledge base first.
```

Add one `<entry>` for each further article. The closing line tells Claude to consult that material before anything else. Together the two pieces ground Claude's responses in a fixed information set, which suits chatbots and knowledge bases that need consistent context.